# Review notes on a draft onboarding email about migrating personal Claude accounts

An office manager drafted instructions for staff moving personal Claude accounts into the company's Team organization. In such a move, "Bring what you can" transfers eligible content, and "Start fresh" closes the personal account without transferring anything. Four lines needed correction.

> "Everyone should pick Bring what you can."

Some people won't see it. If a personal account has too much data to move, the screen says so and omits that option. Tell them they can keep both accounts, and warn that Start fresh, though still offered, moves nothing and can't be undone.

> "If the move errors out, choose Start fresh and carry on."

Delete this line. The right response to a failed move is a retry, then Support if it fails again. Picking Start fresh in between means that whatever hasn't moved yet never will.

> "Google Play subscribers don't need to do anything."

For a Pro, Max, or Ultra plan bought in the Google Play Store, Anthropic asks Google Play to cancel and to refund unused time, and refunds usually take one to two weeks. Staff should check Google Play and cancel there if the plan remains active.

> "Your personal account closes as soon as you move."

Apple App Store subscribers follow a different schedule. Their personal account closes a few weeks after the move and is then deleted per Anthropic's data retention practices. Chats begun there before closure usually move to the organization as well, where the organization can access them, and credits bought after the move aren't refunded.